The backend of a language-tutoring app is written in Go, its admin tooling in Java, and its on-site engineer prefers the command line. All three need a way to leave Claude with no listed repositories for one Slack channel's Bundle, the attached unit that grants Claude access.

With Update Bundle Repositories in the Claude Tag API (beta; Claude Enterprise organizations only), each sends its client's empty list. That is `[]` in JSON, `[]string{}` in Go and `List.of()` in Java. The CLI has one flag per list:

```
--repository '[]'
--read-only-repository '[]'
```

The first clears the write access list and the second clears the read-only list. Emptying a list doesn't end all access. Another Bundle can still grant write access, running sessions keep what they copied, and access that the lists never show stays in the Bundle.